`./workshop breakout <name>` runs a breakout, one of the agent scenarios in Anthropic's agent-sdk-workshop repository. The argument is the breakout's name. A breakout created in the directory `02-breakouts/my-agent` is started like this:

```bash
./workshop breakout my-agent
```

Authors use the command when testing a new breakout, and it also appears under "How to run" in the breakout's README.